**Why a Claude agent has to see its results**

An agent built on the Claude API can take an action and still have no view of what happened next, since Claude works blind unless the outcome is shown to it. Effective work depends on Claude being able to observe and make sense of what its actions produced. Giving Claude that ability is called environment inspection, a crucial part of agent design that is frequently missed.